**How to start using Claude Code plugins in a project**

Plugins are extensions for Claude Code, Anthropic's agentic coding tool. The plugins README in the anthropics/claude-code GitHub repository gives three steps for using them.

**Step 1: Install Claude Code.** The plugins README shows a global npm install:

```bash
npm install -g @anthropic-ai/claude-code
```

The main README of the same repository marks installation via npm as deprecated. On MacOS and Linux it recommends this command instead:

```bash
curl -fsSL https://claude.ai/install.sh | bash
```

On Windows the recommended command, run in PowerShell, is this one:

```powershell
irm https://claude.ai/install.ps1 | iex
```

**Step 2: Start Claude Code in the project.** Navigate to the project and run:

```bash
claude
```

**Step 3: Add plugins.** Use the `/plugin` command to install plugins from marketplaces, or configure them in the project's `.claude/settings.json`.

Two points matter when choosing from Anthropic's own plugins. The first concerns where an installed plugin comes from. The anthropics/claude-code repository contains a marketplace named `claude-code-plugins`, and that marketplace still lists Anthropic's plugins. It installs them from a different repository, anthropics/claude-plugins-official, so the listing and the plugin it installs live in separate places.

The second point concerns one plugin by name. According to the plugins README, `claude-opus-4-5-migration` has been retired.

For detailed installation and configuration, the plugins README points to the official documentation at https://docs.claude.com/en/docs/claude-code/plugins.